Adding a second provider block with `alias = "admin"` felt like the whole job to the engineer behind a marina's berth-reservation bot. Her configuration for the beta `anthropics/anthropic` Terraform provider mixes Claude Managed Agents resources with organization resources on the Claude API, yet nothing in it refers to the new block.

The alias has to be chosen explicitly. Every organization resource, such as `anthropic_service_account` or `anthropic_workspace_member`, gets the line `provider = anthropic.admin`:

```hcl
provider "anthropic" {
  alias           = "admin"
  organization_id = var.organization_id
  profile         = "admin"
}

resource "anthropic_service_account" "deployer" {
  provider = anthropic.admin
  # arguments as listed on the Terraform Registry
}
```

The same line belongs in each organization data source, the blocks that only read existing objects. The agent and its environment go without it and use the unaliased block, which at a terminal follows the active `ant` CLI profile, the workspace login. This layout applies when the workspace already exists.